Before shipping code written against an SDK, a developer may want to confirm the method signatures, check the parameter types and learn whether anything in use has been deprecated. Official API references and working examples give something to check against. In the Microsoft Docs plugin for Claude, the skill that performs this validation of SDK code is microsoft-code-reference.